**Q: Which Claude API endpoint lists API keys?**

A: That is the List API Keys endpoint, a GET request to the base path of the Claude API's organization API key endpoints:

```
GET /v1/organizations/api_keys
```

No key ID appears in this path. It is the only one of the six organization API key operations without one, since retrieve, update, enable, disable and revoke all add `{api_key_id}` to name a specific key. Appending an ID, as in `GET /v1/organizations/api_keys/{api_key_id}`, calls a different endpoint, Retrieve API Key, which returns information about a single key.